A developer comparing two Claude configurations for a language-learning app gets a surprisingly good result from the cheaper one. His spreadsheet lists the model name copied from the settings file, and several rows have blank token counts.

That result cannot be believed yet. Each arm of a Claude eval, meaning each configuration under comparison, needs its serving identity and wiring verified first:

- Record the model id from the response, not from the config, so the record shows what served the request.
- Confirm that usage fields are present for each case.
- Run on an eval surface that reports those fields.

These records are the wiring receipts, and a result without them is not evidence. The developer changes his harness to log the model id and usage from every response, reruns both arms, and only then compares cost and score.